# Self-check: attaching an Amazon S3 bucket to a workspace

These exercises cover customer-owned storage on Amazon S3 for Enterprise Frontier Safeguards, a beta feature of Claude Platform. You register a bucket, activate it, and attach it to a workspace with the Admin API.

**1. Your bucket passed activation on Monday. On Tuesday its default encryption key was changed. No workspace uses it yet. Does Wednesday's attach succeed?**
It doesn't. Anthropic checks the bucket again at attach time and refuses the request because the key changed after activation.

**2. You built the IAM roles with your own tooling and are moving them to the new key. Which role do you leave out?**
Only `media-erasure`. All the others must be allowed to use the new key.

**3. A teammate granted every remaining role access to the new key and called the roles finished. What might be left?**
The `transcripts` and `review` roles have write conditions that name the key. Those conditions have to be updated for the new key as well.

**4. How do you identify the new key in the bucket's default encryption setting, and will any KMS key do?**
Name it by its key ARN. The key must also meet the requirements for a bucket's key in setups built with your own tooling.

**5. The bucket is registered and activated again. An attach is refused in `transcripts_storage`, so you drop that field, and the response is `transcripts_storage_required`. What are your choices?**
Use a bucket that can receive Transcripts and Safety Cases, or contact your Anthropic account team.